Mei wrote a small script for her data team that runs whenever Claude Code refuses one of Claude's tool calls. In some cases the script signals that another attempt is fine. After upgrading, she wants to know whether that signal still invites Claude to repeat any refused call.

Her script is a `PermissionDenied` hook, and the signal is `retry: true`. Claude Code 2.1.331, released November 23, 2026, changed what that value tells Claude: make the refused call again only if the user asked for that call.

So the instruction became conditional. If a teammate asked for a specific command and it was refused, `retry: true` tells Claude to make that call again. For a call the user never requested, it gives no such go-ahead. Mei shouldn't design her hook around `retry: true` as a blanket instruction to repeat.